A video studio lets a Claude Opus 5.5 agent transcode footage through shell commands on an editor's laptop. Given eight clips, it launches the jobs together, and the machine becomes unusable until they finish.

Claude's latest models run independent tool calls in parallel. They may fire several speculative searches while researching, read multiple files at once to build context faster, or run bash commands side by side. Parallel bash commands in particular can bottleneck system performance, which is what the editor is seeing.

The behavior is steerable through the prompt. To reduce parallel execution, add:

```text
Execute operations sequentially with brief pauses between each step to ensure stability.
```

This asks the agent to handle one clip, pause briefly and then begin the next, trading some speed for a laptop that stays responsive.